**Postmortem: a collector that skipped a preservation record**

*Summary.* A scheduled job copied Access Transparency events, the records of Anthropic's access to an organization's covered Claude content, out of the Compliance API Activity Feed. One `cmek_preserve` event, which marks content kept beyond the standard retention window, never reached the team's store.

*The request.* The base call was correct. It sent a GET with the activity type filter and both headers, the same pattern that `anthropic_access` events use:

```bash
curl --fail-with-body -sS -G \
  "https://api.anthropic.com/v1/compliance/activities" \
  --data-urlencode "activity_types[]=cmek_preserve" \
  --data-urlencode "limit=50" \
  -H "x-api-key: $ANTHROPIC_COMPLIANCE_ACCESS_KEY" \
  -H "anthropic-version: 2026-10-21"
```

*Cause.* The job added `created_at.gte` and `created_at.lt` filters for back-to-back hourly windows with a few minutes of overlap. That margin was sized for the feed's usual 1-minute indexing lag, which does not apply to `anthropic_access` and `cmek_preserve` events. They can become visible up to 2 business days after their `created_at`. This event was indexed a day late, when its window had long been read and closed.

*Contributing misreading.* The author treated `created_at` as the time of appearance in the feed. It is the time Anthropic recorded the event. Visibility usually follows shortly after, but not always. The other timestamp, `accessed_at`, gives the time of the human access, or the time of preservation on a `cmek_preserve` event.

*Fixes.*
- Consecutive windows now overlap by at least 2 business days for both event types, and repeats are discarded by `id`.
- The dashboard lost its "live" label. Delivery happens within 2 business days of the access or preservation, so the feed is not a real-time alerting channel.